A video-captioning service runs its whole stack in one AWS region, and the developer wants Claude requests to go straight to that region too, with no extra routing configuration to manage.

For Claude in Amazon Bedrock, the regions marked In-region only support direct single-region routing without an inference profile. An inference profile is the mechanism that spreads requests over several regions in a geography. Seven regions carry the mark:

- `ap-northeast-1` (Tokyo)
- `ap-southeast-4` (Melbourne)
- `eu-north-1` (Stockholm)
- `eu-west-1` (Ireland)
- `us-east-1` (N. Virginia)
- `us-east-2` (Ohio)
- `us-west-2` (Oregon)

A stack in Oregon or Ireland qualifies. One in Frankfurt (`eu-central-1`), Sydney (`ap-southeast-2`) or N. California (`us-west-1`) does not, because those regions list only global plus a geography profile. Regional endpoints are priced 10 percent above global ones, and this list covers the Messages API.